**Q: A colleague wants access to edit our Desktop 3P pages in the Enterprise Admin Console. It's only configuration, so is there any real risk?**

There is. Several console settings can run a command on a developer's computer through Claude Code, in some cases without asking the developer:

- On the **Connection** page: **AWS profile name**, **AWS config directory**, **GCP credentials file path**, and **Helper script**
- On the **Telemetry & updates** page: **OTLP headers helper script**
- In your JSON: `hooks` and `statusLine`

Give the Owner role, and any other access to the **Desktop 3P** pages, the **Claude Code** page, or groups' policies, only to people you trust to run programs on developers' computers. Decide on your colleague's request by that standard.